A figure taken from a rent roll, a T12 operating statement, an offering memorandum, a loan or a lease can be traced back when it carries a citation to the page or cells it came from. Citing every figure in that way is what the Claude marketplace listing claims for CREparser Deal Review, a plugin for screening and due diligence on commercial real estate deals.